Lars built a weekend project that lets Claude check ski-lift status by contacting his own web service. He barely collects anything about users, so he figures he can skip writing up how data is handled before asking Anthropic to list it.

The Anthropic Software Directory Policy says otherwise. For Software in Anthropic's Directories, such as Model Context Protocol servers, plugins, and apps, the privacy policy requirement applies when the Software collects user data or connects to a remote service. Either condition is enough, and Lars's tool connects to a remote service.

He must provide a clear, accessible privacy policy link that explains data collection, usage, and retention. He must also give Anthropic links to all applicable privacy policies and ensure those policies are presented to users as required by law.